A Claude Pro, Max, or Ultra subscriber who wants a ceiling on monthly pay-as-you-go costs can cap how much goes to usage credits, which pay for use past the plan's limits. The cap is set under Settings > Usage by clicking "Adjust limit." Someone who prefers no spending restrictions at all picks the option named "Set to unlimited."